To learn who consumed tokens in an organization, the Claude API picks one identity per piece of usage. An API key is reported only if no user, service account or federated (cloud-platform) identity is attributed, and those three take priority in that order. Expect null in three cases: unattributable usage, user and federated usage viewed by a member with access to only some workspaces, and identities the server can't render, which still get separate rows. This breakdown appears in `group.actor` on the beta Get Token Usage By Dimension endpoint.

```
GET /v1/organizations/analytics/usage?starting_at=2026-03-01T00:00:00Z&group_by[]=actor
```